Scholar Gateway (Beta), the Wiley connector for Claude, lets Claude ground its responses in peer-reviewed sources. Answers come with verifiable citations, DOI links (digital object identifier links that point to the cited article) and complete source metadata. With these, a user can check that a claim is backed by sourced research and that AI-assisted work meets professional research standards. The Beta covers Wiley content only.